Priya runs the platform team at a logistics company, and a nightly reporting job has just been retired. The job's machine identity still belongs to the analytics workspace in her Anthropic organization, and she wants it out of that one workspace.

The Claude API has an endpoint for this, Delete Service Account Workspace Member. It removes a service account from a workspace, and both IDs go in the path of a DELETE request:

```
DELETE /v1/organizations/workspaces/{workspace_id}/service_accounts/{service_account_id}
```

Priya authenticates with an OAuth access token that has the `org:admin` scope, because Admin API keys are not accepted. Her analytics workspace is active and is not the default one, so neither exception applies to her: archived workspaces return 400, and the implicit default-workspace membership persists even after a 200.